**The content test for Agent Skills**

Each piece of content in an Agent Skill should face one question: "Would the agent get this wrong without this instruction?" If the answer is no, the content is cut. If the author is unsure, the content is tested. The same reasoning extends to the skill as a whole: when the agent already handles the entire task well without it, the skill may not be adding value.